If a project leaves `effort` unset and expects `medium` on the Claude API, wants adaptive thinking always on, and needs knowledge that is reliable through October 2026, two current Claude models meet all three conditions. Both also provide 1M tokens of context and 128K tokens of max output. The one priced at $2 input and $10 output per million tokens is Claude Sonnet 5.6; the one priced at $4 and $20 is Claude Opus 5.6.